A C# desktop tool for scheduling field technicians lists its third-party packages and licenses on an About screen. It depends on the Claude `Anthropic` package and on `Anthropic.Mcp`. The developer knows `Anthropic` becomes Apache 2.0 at 13.0.0, the first version for Claude API version `2026-10-21`, and goes looking for a matching 13.0.0 cutoff for the second package.

The version to watch is 1.0.0. `Anthropic.Bedrock`, `Anthropic.Vertex`, `Anthropic.Foundry`, `Anthropic.Aws`, `Anthropic.GoogleCloud`, and `Anthropic.Mcp` each go from the MIT License to the Apache License, Version 2.0, in their own 1.0.0 releases.

Those 1.0.0 releases need version 13.0.0 of `Anthropic` and should be adopted in the same upgrade. Once `Anthropic.Mcp` is at 1.0.0, both About screen entries read Apache 2.0. The new license requires no change to how the tool calls Claude.